Developers who want the SDK to retry refused Messages API requests get the widest model choice on the Claude API, on Microsoft Foundry (hosted on Anthropic), and on Claude Models on Google Cloud in either its Google managed or Anthropic managed form. Grouped by family, the supported models are Claude Fable 5.2, 5.1, and 5; Claude Mythos 5.2, 5.1, and 5; Claude Opus 5.6, 5.5, and 5; Claude Sonnet 5.6 and 5.5; and Claude Haiku 5.5. The feature, in beta there, is client-side fallback.